**What steps belong in a runbook for swapping a vault secret through Terraform?**

*I'm documenting our rotation procedure for an `anthropic_beta_vault_credential`. So far I have one step: update the variable that holds the secret, then apply. Anything missing?*

One step is missing, and without it the new secret isn't sent. In the Anthropic Terraform provider (beta), a vault credential's secret arguments are write-only: Terraform sends them to the API and keeps no copy. Terraform can't detect when such a value changes, and the API never returns secrets. Each write-only argument has a companion `_wo_version` argument that tells Terraform to send a new value. The runbook should read:

1. Supply the new secret to the write-only argument, such as `token_wo`.
2. Change the matching version argument, which for `token_wo` is `token_wo_version`.
3. Run `terraform apply`.